**Decision guide: which file to edit when customizing Field monitor in Claude Managed Agents**

The Field monitor quickstart for Claude Managed Agents has an agent definition (`agent.md`) and a deployment (`deployment-weekly-field-digest.yaml`). The deployment's fields are `name`, `agent`, `environment_id`, `vault_ids`, `initial_events`, `schedule` and `budget`. It finds its companions by relative path, with `agent: "./agent.md"` and `environment_id: "./environment.yaml"`.

**To change the day or hour, edit `schedule` in the deployment.** The block takes `type: cron`, an `expression` and a `timezone`. The shipped values run the agent at 9:00 every Monday, Los Angeles time:

```yaml
schedule:
  type: cron
  expression: "0 9 * * 1"
  timezone: America/Los_Angeles
```

**To change the spending cap, edit `budget` in the deployment.**

```yaml
budget:
  type: limit
  max_list_cost:
    currency: USD
    amount: "500"
```

Write `amount` as a string in cents. The template's `"500"` is five dollars, and a $10 cap would be `"1000"`.

**To find the vault list, look in the deployment.** It ships as `vault_ids: []`. The Notion MCP server that the agent uses is declared elsewhere, under `mcp_servers` in `agent.md`.

**To change the shape of the digest, edit the instructions in `agent.md`.** They currently have the agent cluster posts by theme, not by source. Each cluster gets one paragraph of synthesis, the strongest 2-3 sources and a "so what" line that separates changes affecting builders today from lab-only results. A separate list names the people whose posts prompted the most discussion in the window.

**To rename or move a file, update the paths.** If `agent.md` moves, the deployment's `agent` value needs the new relative location.